`OK` is the output `openssl verify` must print after you issue a server certificate from your own new certificate authority (CA) for a Claude Enterprise MCP tunnel. Without it, revoke nothing, correct any setup error and repeat the issuing step, taking care not to overwrite the old Secret name in your records. After a pass on Helm, let the rollout end and confirm that this command shows no old pod:

```bash
kubectl -n mcp-tunnel get pods -l app.kubernetes.io/component=gateway
```